Nadia leads a small payments team. A support colleague posted in their engineering channel that refund totals were rounding wrong, and everyone was mid-task. She wanted someone to look at it today without pulling a person off their work.

Claude Tag fits this case. It needs two things in place: Claude Tag added to the channel and the repository connected. A team member then replies to the bug report and asks Claude to fix it. Claude reproduces the bug, finds the cause and opens a draft pull request. Nadia replied under the report, named the repository and asked for a fix. Claude posted its progress in the thread, and the decision about merging stayed with an engineer on her team.